The `region` variable in the Terraform file for a Claude Enterprise Frontier Safeguards (EFS) S3 bucket must agree with the region that `AWS_REGION` or your AWS profile sets; a mismatch stops the apply. The file also works only in standard AWS regions. In AWS GovCloud (US), China or another separate part of AWS, the apply ends with nothing created, since the Anthropic AWS account trusted by the IAM roles exists only in the standard regions. A bucket name already in use, whether in your AWS account or someone else's, likewise stops it before anything is created.